**Q: We run volume-licensed Outlook 2019. I figured an add-in would behave the same in any desktop Outlook, but the Claude pane is just empty. Why?**

The Outlook edition matters. Outlook 2016 and Outlook 2019 in their perpetual or volume-licensed editions are not supported by Claude for Outlook. They can run add-ins in an older browser engine, and the Claude pane may stay blank there.

There are two ways forward. You can update to a current Microsoft 365 subscription version of Outlook, or you can use Outlook on the web. Either way, your mailbox has to be on Exchange Online through Microsoft 365, since mailboxes hosted on Exchange on-premises are not supported.